Which cases should a newly approved agent handle first? For a phased rollout, Anthropic's forward deployed engineers say to begin with the case types where it performed best during production shadow mode (running on live cases beside the existing process, with nobody acting on its outputs) and to broaden from there. Starting with selected case types is one of three choices, alongside an all-at-once launch and a time-boxed pilot. Teams make this decision in Plan the rollout, step 12 of Anthropic's idea-to-production agent playbook.